Some jobs split into many pieces, some can proceed in parallel, and some are long tasks that ought to finish sooner. In Claude Managed Agents (beta), an agent handles these by starting a workflow run, and its `system` prompt is what tells it that a task warrants one. A developer tracks progress through the run's phases, and every thread in the run is readable. The capability is named dynamic workflows, and the setting behind it is `"workflows": {"type": "enabled"}` inside the agent's `multiagent` block.